EFS whole-application setup, in which one user profile covers an application for Enterprise Frontier Safeguards (EFS) on Claude Platform, has two numbered steps and a final check:

1. Get the user profile approved for your whole application.
2. Send the user profile's ID on every request.

Verification with test requests follows. If your organization isn't set up yet, do that ahead of step 1, and carry out its workspace step in the Claude Console.